`client.beta.agents.create` followed by `client.beta.sessions.create` is the minimal two-step flow for Claude Managed Agents in Python, given an existing `environment`. Step one defines the agent from a name, a model (here `claude-opus-5-6`) and tools. Step two starts a session, and the returned object exposes `id` and `status`.

```python
agent = client.beta.agents.create(
    name="Coding Assistant",
    model="claude-opus-5-6",
    tools=[{"type": "agent_toolset_20260401",
            "default_config": {"enabled": True, "permission_policy": {"type": "auto"}},
            "configs": [{"name": "web_fetch", "enabled": False},
                        {"name": "web_search", "enabled": False}]}],
)
session = client.beta.sessions.create(
    agent={"type": "agent", "id": agent.id, "version": agent.version},
    environment_id=environment.id,
    async_tools={"type": "enabled"},
)
print(session.id, session.status)
```